`auth`, set on an `mcp_servers` entry with `type: agent_token` and an `audience`, tells a self-hosted Claude Managed Agents server to authenticate the agent with a signed JWT that names it. The header is `Authorization: Bearer <token>`, and the token takes the place of a vault credential.

```yaml
mcp_servers:
  - type: url
    name: tickets
    url: https://mcp-gateway.example.com/tickets
    auth:
      type: agent_token
      audience: https://mcp-gateway.example.com
```

Add the field only for MCP servers whose operator you trust. Until the token expires, any holder can act as the agent at that audience.